Organizing leads and lists, running outreach sequences and pushing to a CRM (customer relationship management system) are tasks that one Claude marketplace listing says can be done directly in Claude. The plugin it describes is Hunter. In the listing's words, users can "organize leads and lists, run outreach sequences, and push to your CRM -- directly in Claude," alongside Hunter's email finding, email verification, contact search by domain and data enrichment.